**Q: We just wired up our identity provider to Claude for Government, and people land on a page titled "Email address missing." They definitely typed their email. What is it complaining about?**

The page refers to what your identity provider sent, not to what the person typed. **Email address missing** means the provider didn't send an email address during sign-in.

You can fix it in either of two places. Add an email attribute or claim in your identity provider so that the address is included. Or, as a tenant administrator, name the attribute or claim under **Attribute mapping** in Claude for Government.